To highlight evidence, a biology flashcard maker searches the textbook for the words of Claude's answer. The search often finds nothing, since the answer is phrased differently from the book.

The citations feature of the Claude API keeps the two wordings apart. In a cited text block of the response, `text` is Claude's own statement of the claim, and `cited_text` inside each citation is the exact passage, which the API extracts directly from the document.

```json
{
  "type": "text",
  "text": "water is essential",
  "citations": [{
    "type": "page_location",
    "cited_text": "Water is essential for life.",
    "document_index": 1,
    "document_title": "PDF Document",
    "start_page_number": 5,
    "end_page_number": 6
  }]
}
```

The card shows `text` as its answer and `cited_text` as the quotation, with the page fields locating it. The developer sets `"citations": {"enabled": true}` on the textbook's `document` block in a Messages API request to `claude-opus-5-6` and removes the string search.